A full cross, every latency lever tested with every other, is what the measured search for a Claude API workload avoids, because no real eval can afford it. The search runs in stages for each workload instead. Caching is measured first. Model, effort and thinking are then swept together. After that, every other change is measured once, and finally combinations (sets of changes switched on together) are tried on the best configurations, meaning the best model x effort x thinking settings.